Lena returns to a game-modding project on a laptop that has sat in a drawer for months. She opens her coding assistant, picks a model, and every prompt fails with HTTP 400, although her colleague's machine works with the same setup.

The assistant is Claude Code, and the response from the Claude API's Messages API (`POST /v1/messages`) carries `claude_code_version_too_old` in `error.details.error_code`. The API returns this code when a request comes from a Claude Code version older than the required minimum. That minimum can come from either of two places: the model being requested or the organization.

The cause is the installed version, not the wording of Lena's prompt. She should update Claude Code and then retry the request.